Pete Mayolo, Owner and President of Mayolo and Associates, is one of the Thomson Reuters customers quoted in Anthropic's case study. Speaking about CoCounsel, the Thomson Reuters AI platform that Claude in Amazon Bedrock helps power, he said, "From a time-saving perspective, I can easily see it cutting the time in half, maybe even more."